**How should I turn Claude's cited "field: value" lines into a dictionary?**

*I prompt Claude for one line per field with citations on, and I've rebuilt the lines from the text blocks. What rules keep stray lines like a closing note out of my data?*

Four rules cover it for this Claude API pattern. Ignore any line without a colon. Split the others at the first colon only, giving a name and a value. Trim spaces from each. Discard lines whose name isn't among the fields you requested, which removes things such as a closing note.

```python
def to_fields(lines, expected):
    # lines: dicts holding "text" and "citations"
    result = {}
    for line in lines:
        if ":" not in line["text"]:
            continue
        name, value = (s.strip() for s in line["text"].split(":", 1))
        if name in expected:
            result[name] = {"value": value, "citations": line["citations"]}
    return result
```